`--decrypt` is the qpdf option that removes password protection from a PDF, and it requires the password. The password is supplied through `--password=`, followed by `--decrypt`, the encrypted input file and the name of the output file. In the pdf skill's REFERENCE.md in Anthropic's anthropics/skills repository, the sample password is `secret123`.

```bash
qpdf --password=secret123 --decrypt encrypted.pdf decrypted.pdf
```